**We call Claude through Microsoft Foundry and Google Cloud. Is refusals and fallback pricing still beta there, or limited to the first-party API?**

Neither. Refusals and fallback pricing, which sets out which declined requests are billed and what a retry on another model adds, is listed as stable on both of your platforms. The full list of platforms where it is stable:

- Claude API
- Amazon Bedrock
- Amazon Bedrock (bedrock-runtime)
- Claude Platform on AWS
- Claude Models on Google Cloud (Anthropic managed)
- Claude Models on Google Cloud (Google managed)
- Microsoft Foundry

Both Google Cloud offerings are included, so it holds whether Anthropic or Google manages yours. The refusal billing rules apply on every platform, though the billed refusal categories can change.